A Workload Identity Federation rule, which lets a CI job authenticate to the Claude API with an identity token in place of a stored key, should be enabled for a single workspace when it serves the `ant` CLI's `ant apply`. Choose the workspace recorded in the lockfile `claude-lock.json`. With the rule scoped that way, the token exchange needs no workspace ID, and the credentials resolve to the workspace that `ant apply` accepts.